`demand-intake`, the pre-drafting skill for demand letters in the litigation-legal plugin of Anthropic's claude-for-legal repository, does not run the conflicts check. That check lives in the matter-intake workflow or outside the skill. The skill does give Claude one related duty: if the counterparty is a customer or known entity, Claude should flag that the demand should clear conflicts before sending, per this configuration file:

```
~/.claude/plugins/config/claude-for-legal/litigation-legal/CLAUDE.md
```